**Q: My parser expects `created_at` from a Claude Files API upload to be a Unix integer. A reviewer flagged it. Who's right?**

The reviewer is. In the sample upload response for a PDF, `created_at` is a date-time string:

```json
{
  "id": "file_011CNha8iCJcU1wXNR6q4V8w",
  "type": "file",
  "filename": "document.pdf",
  "mime_type": "application/pdf",
  "size_bytes": 1024000,
  "created_at": "2025-01-01T00:00:00Z",
  "downloadable": false,
  "expires_at": null
}
```

Check the other fields while you're there. The numeric value is `size_bytes`, and `downloadable` is a boolean that is `false` for any file you upload. This sample has `expires_at` as `null`, so your parser has to accept that value. The `id` is what you later pass as `file_id`. Every field of this file object is described in the API reference.